The Platform Zero Data Retention terms, once accepted, can lead to zero data retention (ZDR) turning on at any time on Microsoft Foundry, Amazon Bedrock, and Claude Models on Google Cloud (Google managed). There, ZDR can cover an entire subscription, account, or project. If customers ("end customers") who aren't eligible already use the covered models in one, move their traffic before accepting. If you've already accepted, move it right away. Where Anthropic gave a later date for a specific model, that model's traffic can be moved by that date instead.